A regional library network has an agent work through large batches of catalog records, with longer jobs proceeding alongside the conversation. A librarian presses Halt, and the screen shows a spinner that waits for the agent to go quiet. It spins on and on.

In Claude Managed Agents (beta), a `user.interrupt` event normally ends the interrupted turn with a `session.status_idle` event whose `stop_reason.type` is `end_turn`. Open workflow runs change that picture. The interrupt ends none of them, and a run that is running can keep the session `running`, so the idle event might not arrive.

Two fixes follow for the library's app. Clear the spinner when the `user.interrupt` event appears on the stream, which happens once the agent has applied it, instead of waiting for idle. And word the status message so that the librarian knows the open workflow runs have not been ended.